**How are tools and permissions shown on a Bedrock thread?**

*When I pull a thread from a Managed Agents session on Bedrock, can I see how the agent's tools are configured, including the permission setting?*

Yes, they appear under `agent.tools`, which is an array. In the example response of the Get Session Thread (Amazon Bedrock) endpoint, part of the Claude API's beta Managed Agents interface, it holds one toolset entry:

```json
"tools": [
  {
    "configs": [],
    "default_config": {
      "enabled": true,
      "permission_policy": {
        "type": "always_ask"
      }
    },
    "type": "agent_toolset_20260401"
  }
]
```

The entry's `type` is `agent_toolset_20260401`, and its `configs` array is empty in this sample. The `default_config` object sets `enabled` to `true` and carries a `permission_policy` whose `type` is `"always_ask"`.